**Q: So I got the road trip planner running and jumped around the README demos, asking quick things like a single park fact. Some of them fell flat. Does the order matter?**

It does. The setup walkthrough for Anthropic's road trip planner quickstart says to do the README's four steps in order. Step 2 is the vault demo, and it only lands once a real conversation exists. Step 3 is the model picker, built on `agent_with_overrides`. Step 4 is the multi-agent review, which needs a request for a full itinerary; a one-fact question is not enough for it. Hold a real conversation before trying the vault step, and ask for a complete trip plan when you reach the review step.